**Why a build log can be an attack surface for Claude**

Even a build log returned by a tool may contain words that someone outside the development team was able to influence. The same holds for a support ticket, an incoming email, or a page that a tool fetched. Once such text is placed in tool output on the Claude API, instructions hidden inside it can try to steer Claude away from its task. This attack is called indirect prompt injection, and it can occur with any tool that Claude uses.